A museum audio-guide company loses a gallery as a client. Its developer wants one shell command that ends the gallery's payment link, using the service account token already on hand.

The unlink endpoint of the Claude API does this for Linked billing customers. It is part of Claude Platform OAuth, a beta whose endpoints and parameters can change. Put the customer's user profile ID in the path and your app's client ID in `oauth_app_id`. `ANTHROPIC_AUTH_TOKEN` holds the operator service account's access token.

```bash
curl https://api.anthropic.com/v1/user_profiles/uprof_01HV9Z/unlink \
  -H "authorization: Bearer $ANTHROPIC_AUTH_TOKEN" \
  -H "anthropic-version: 2026-10-21" \
  -H "anthropic-beta: user-profiles-search-2026-08-30" \
  -H "content-type: application/json" \
  -d '{"oauth_app_id": "clid_01ABcDeFgHiJkLmNoPqRsTuV"}'
```

The response contains `revoked_connection_ids`. When no connection was active, that list is empty. The call ends every connection of the app on the gallery's profile.